**Files written by tres-erp-rule-suggestions**

The `tres-erp-rule-suggestions` skill in the TRES Finance plugin for Claude Code tells Claude to save the data it fetches to `data/<org_name>/` in the working directory. It defines five files:

- `org_info.txt`, with the org name, display name, and cost basis mode
- `wallets.txt`
- `chart_of_accounts.txt`
- `existing_rules.txt`
- `transaction_profile.txt`

The last file is optional, and Claude skips it if the user says so.